**Q: What's the install line for the dependencies of the claude-quickstarts `agents` project, and are there version caps I should know about?**

The README of the `agents` project in anthropics/claude-quickstarts gives a single pip command for both libraries:

```bash
pip install "anthropic>=2.0.0,<3" "mcp>=2.0"
```

There is one cap. The specifier `anthropic>=2.0.0,<3` pins the `anthropic` Python library to version 2.0.0 or later but below 3, so this command will not install a 3.x release. The `mcp` library has only a lower bound, `mcp>=2.0`, with no upper limit in the command. Apart from these two libraries, the project requires Python 3.10+ and a Claude API key set as the `ANTHROPIC_API_KEY` environment variable.